**I'm defining the column type for quantized Voyage AI embeddings in the index behind my Claude app. What value ranges do the 8-bit options return?**

That depends on which of the two 8-bit values you pass to `output_dtype`, the parameter that sets the output data type on supported Voyage AI models. In both cases each embedding is a list of 8-bit (1-byte) integers.

With `int8`, the integers are signed and run from -128 to 127. With `uint8`, they are unsigned and run from 0 to 255. Choose a signed or unsigned byte type to match.

Compared with the default `float` type, which spends 4 bytes per value, 8-bit quantization cuts storage, memory, and costs by 4x. The `float` type still gives the highest precision and retrieval accuracy.